To save a database lookup, the developer of a resume-polishing mobile app stores each upload's identifier on the phone and lets the app send it with every request. The server drops it straight into a `document` block for Claude.

This is unsafe with the Files API on the Claude API. A file is scoped to the workspace it was uploaded in, not to an end user, conversation or session, and any request in that workspace can reference it. A tampered client that submits someone else's `file_id` would have Claude read that file. File IDs from untrusted sources must never be accepted. The server should keep its own record of which `file_id` belongs to which account and choose the ID itself. Files that must stay separate belong in their own workspace, accessed only with API keys scoped to that workspace.